**Q: I just need to classify one batch of content, once, and the criteria won't change. My hunch is that Anthropic's content policy enforcement cookbook is more machinery than I need. Fair?**

Your hunch matches the cookbook's own advice. Its README, in `capabilities/content_moderation` of the claude-cookbooks repository, calls the pattern overkill for one-off classification "with no policy-change story," and says that a single classification prompt does the job there. The pattern means having Claude compile a written policy into rules, having Claude extract typed fields from each submission, and letting a plain-Python rule engine decide the verdict. The README recommends it instead for situations like a frequently changing policy or content that is re-checked across policy versions.